**First time writing a verdict for Inference hooks. What's the minimal "yes", and where does my explanation go for a "no"?**

To let the request proceed, your AI security server returns this JSON object:

```json
{"action": "allow"}
```

To deny, put the user-facing reason in the verdict's `deny_reason` field. Write it for the end user, because it appears in the blocked-by-policy message they see. That message has two parts in order: your per-request `deny_reason`, then a standing message configured by your Claude Enterprise organization's administrators, such as who to contact or where to request an exception. When no standing message is configured, a built-in default takes its place and directs the user to contact the administrators.